pdfimages is a poppler-utils tool that works with the images embedded inside a PDF. With `-list` it prints information about the images and extracts nothing. With `-all` it extracts them in their original format. The pdf skill's REFERENCE.md in Anthropic's anthropics/skills repository also gives the combination `-j -p` as the way to extract all embedded images with metadata.

```bash
pdfimages -list document.pdf
pdfimages -all document.pdf images/img
pdfimages -j -p document.pdf page_images
```